**Q: inbox-manager digest, Small Business plugin. What sections, what order?**

There are seven parts. The inbox-manager skill in Anthropic's Small Business plugin (repository anthropics/knowledge-work-plugins) lays out its email digest in this order:

1. A one-line headline saying how much came in and how much needs the owner.
2. Needs you, the items that require the owner.
3. Drafted and waiting, the replies already written.
4. Handed off, the items passed to another skill.
5. Covered by someone else, the threads that a colleague already answered.
6. Handled, a single count with categories.
7. The approval prompt, which is one question.

The full text of each drafted reply follows underneath the digest and is not one of the seven parts.